**Using the Claude Fable 5 successor through a cloud provider**

A team that builds on AWS, Google Cloud, or Microsoft can reach the successor to Claude Fable 5 there. On AWS, both Claude in Amazon Bedrock and Claude Platform on AWS carry it. Google Cloud customers find it in Claude Models on Google Cloud (Google managed), and Microsoft customers find it in Claude in Microsoft Foundry. The Claude API offers it as well. The model served in all five places is Claude Fable 5.1.